**Q: My understanding is that Claude's memory keeps projects apart and that I can inspect what it has stored. Correct?**

Yes, both match what Anthropic says on its memory import page, claude.com/import-memory. That page makes three claims about Claude's memory. First, Claude learns your preferences across conversations. Second, it keeps project context separate "so nothing bleeds together," meaning context from one project is kept out of another. Third, you can see everything Claude remembers, and you can edit it as well, so the access goes beyond viewing. Anthropic groups these points under the heading "Memory that understands how you work."